**A nightly script keeps running after its author is signed out**

At an online bookstore, a developer is investigating a former IT lead's account. She signs him out of Claude everywhere, yet the member-sync script he wrote runs successfully that night with a key he created.

The beta sign-out request in the Claude Enterprise Admin API, `POST /v1/organizations/users/{user_id}/sign_out`, doesn't end API keys. They keep working, including Admin API keys that the signed-out person created.

Stopping an Enterprise Admin API key means deleting it:

1. In claude.ai, open **API** under **Organization settings** (`https://claude.ai/admin-settings/api-access`) and delete the key in the **Keys** section.
2. If the key isn't listed there, delete it on the API keys page of admin.claude.com (`https://admin.claude.com/api-keys`).

The developer's investigation checklist needs key deletion as its own step, because repeating the sign-out leaves the script's key working.